An incident-response team at a verified organization is choosing a model for a new playbook-writing assistant. A colleague suggests copying the setup of an older internal tool, which calls Claude Mythos 5.1 and rewrites past messages to save space.

Claude Mythos 5.1 (`claude-mythos-5-1`) is the previous Mythos, offered only to verified organizations. It is the same model as Claude Fable 5.1 in capabilities, limits, per-token pricing and API behavior, with one exception. The API enforces its history-editing check, which concerns edits to earlier turns, by default on the Claude API, Vertex and Foundry. Rewriting past messages collides with that check. The model is also not offered on Claude Platform on AWS.

For new work the team should prefer `claude-mythos-5-2` where the organization has access, and `claude-fable-5-2` otherwise. Both enforce the check for every account, so the rewriting has to stop either way.